**Can everyone start on the same Monday?**

The chief of staff at an education company wants all 300 employees using Claude Design at the start of the new term. He asks the administrator whether some cap forces them to add people in batches.

There are no strict limits on how many users a Team or Enterprise organization can onboard to Claude Design at once. Even so, Anthropic recommends a phased approach to ensure quality and successful adoption. That sequence starts with 2–4 trusted designers and design leads setting up the design system, which keeps projects true to the brand. The full design team follows, then product managers, UX researchers, and adjacent functions, and finally the entire organization or specific departments.

If everyone starts before the design system is set up, their designs will be functional but won't reflect the company's brand.